**What remains when a custom role takes over the session**

Olga, a release engineer, runs a scripted job as her own reviewer role. She assumed that her instructions would be added to the usual ones and that the repository's git state would be supplied. Both assumptions need correcting.

When a whole Claude Code session runs as a custom subagent (a specialized assistant with its own prompt) through `--agent`, these rules apply:

- The subagent's system prompt replaces the default Claude Code system prompt entirely, as `--system-prompt` does, unless the agent's prompt is empty.
- `CLAUDE.md` files and project memory still load through the normal message flow, even when the agent's definition sets `omitClaudeMd`.
- A session run with `-p` as a custom agent that has its own prompt starts without the git status snapshot.

Olga therefore writes the agent's prompt to stand without the default one, and she doesn't count on the snapshot in `-p` runs.